**Read-only entries and Claude's file tools**

An `allowedWorkspaceFolders` entry with `mode` set to `ro` gives Claude Code read-only rules on a Linux or macOS host in a Claude Desktop SSH remote session (version 2.31226.0 or later). Where the rules apply, Claude's file tools refuse to create or change any file under the path, and bypass permissions mode doesn't lift the refusal. Nesting doesn't create an exception either: a writable entry placed inside a read-only one is read-only for the file tools.